**Review comments on a pull request that adds Claude Sonnet 5.5 notes to a repository**

The pull request adds this text to a project that calls Claude Sonnet 5.5 through the Claude API:

```text
Model: claude-sonnet-5-5
Instructions used on claude.ai: see the system card
Safety evaluations: TODO, find link
Cache reads: 10% of input price on all Claude models
Retirement: unknown
```

**Line 2.** This points to the wrong document. The standing instructions that Claude Sonnet 5.5 runs with on claude.ai and the Claude apps are its system prompt, and that prompt appears in the Claude Platform release notes. Please link https://platform.claude.com/docs/en/release-notes/system-prompts/claude-sonnet-5-5.

**Line 3.** The system card belongs here. It is Anthropic's document on the safety evaluations and deployment decisions for Claude Sonnet 5.5, and its address is https://www.anthropic.com/document/claude-sonnet-5-5-system-card.

**Line 4.** No single percentage holds for every model. A cache read, the price of reading prompt content from the prompt cache, is 5% of the base input price on Claude Sonnet 5.5, or $0.10 per million tokens. On Claude Fable 5.2 it is 2.5%. Replace the line with the Claude Sonnet 5.5 figure and a link to https://platform.claude.com/docs/en/about-claude/pricing. That Pricing page carries the complete price list, with prompt caching rates and batch discounts included.

**Line 5.** There is a published commitment: Claude Sonnet 5.5 will be retired not sooner than September 28, 2027, and its status is Active (legacy). Record that, and add https://platform.claude.com/docs/en/about-claude/model-deprecations. The "Model deprecations" page covers every Claude model's lifecycle status and retirement commitments, so the link also serves for other models that this project adopts. It is worth adding that Claude Sonnet 5.6 is the current Sonnet model and that Anthropic suggests considering a migration to it.